A community garden tracks plot assignments in a desktop spreadsheet, and its volunteer developer wants Claude Sonnet 5 to highlight several scattered cells and mark them as vacant. Early attempts select the wrong cells or lose the earlier selection.

For spreadsheet work, the computer use tool, which gives Claude mouse, keyboard and screenshot access to a desktop, has fine-grained mouse controls. `left_mouse_down` and `left_mouse_up` treat pressing and releasing the button as separate actions. Used together with modifier-key combinations, they are the recommended way to select individual cells. Because the developer's application executes every call, its handlers need to implement those actions, and the prompt can point Claude toward them.

A first-try success is still not guaranteed. Complex spreadsheet operations might take multiple attempts, so the volunteer lets the agent loop continue past one failed selection and checks the finished sheet before saving it.